**Check the npm version before installing Claude Code**

Before installing Claude Code through npm, look at what `npm --version` prints in your shell. A version number that begins with `12` changes the instructions: the usual command, `npm install -g @anthropic-ai/claude-code@latest`, should not be used in that case. Claude Code's docs cover this situation under the title "Fix an npm 12 install", and those steps apply instead of the ordinary global npm install.